The generated-file-or-artifact 404 in the Claude Compliance API has type `not_found_error` and applies to `claude_gen_file_...` IDs (tool-generated files) and `claude_artifact_version_...` IDs (artifact versions). Its fix begins with Get chat messages, called on the chat that the ID came from. Take the first step that matches. If the chat's `deleted_at` is populated, or a `claude_chat_deleted` activity names the chat, the content is gone and the ID should leave your queue. If the lookup itself returns 404, treat the case as chat not found. If the chat is not deleted, compare the ID with the `generated_files` and `artifacts` arrays on its messages.